# Troubleshooting Agent Skills in Claude Code

An Agent Skill is a directory with a `SKILL.md` file holding a name, a description and instructions. These entries address common confusion in Claude Code.

**"I can't find the Excel or Word Skill."**
Nothing is misconfigured. Claude Code does not include the pre-built document Skills for PowerPoint, Excel, Word or PDF. The Skills you write yourself are supported.

**"My custom Skill isn't being picked up."**
Check the location first. Personal Skills belong in `~/.claude/skills/`, and project Skills belong in `.claude/skills/`. Then confirm that the Skill is a directory containing `SKILL.md`. Claude discovers such directories and uses them automatically.

**"Do I have to upload it through the API first?"**
No. Custom Skills in Claude Code live on the filesystem, and no API upload is involved.

**"The Skill is in the right place, but Claude didn't use it."**
Look at the description. When a session starts, the system prompt carries just a name-and-description snippet per Skill, added after the core system prompt. Claude reads the full instructions once a request matches that description. A useful model is the one for a custom `pdf-processing` Skill, which states what the Skill does and then adds: "Use when working with PDF files or when the user mentions PDFs, forms, or document extraction."

**"Where do I install the Claude API skill?"**
You already have it. The open-source Claude API skill comes bundled with Claude Code.